**Decision guide: does Anthropic's financial services guide to building autonomous AI agents address your questions?**

Four questions can help a reader at a financial institution match a need to what this Anthropic guide says that it covers.

**Do the problems it describes match yours?**
The guide starts from three sources of pressure: customers who expect real-time, personalized financial experiences, digital-native competitors that are taking market share, and aging infrastructure that is costly to modernize. In its view, the manual technologies and processes that used to mark prudent risk management have become operational bottlenecks, and these limit both growth and innovation.

**Are you looking for uses of autonomous agents?**
Fraud detection and customer service are the two uses named in the guide's list of what readers will learn, and the list adds that more are covered.

**Do you need a build plan that fits current systems?**
Step-by-step blueprints are provided for building agents with Claude in Amazon Bedrock, and those agents are intended to work within existing systems. Claude, in the guide's description, is Anthropic's family of state-of-the-art foundational models, designed for safety and reliability. Amazon Bedrock supplies fully managed generative AI infrastructure for deployment. Planning material also includes realistic timelines and team structures.

**Do you want accounts from other organizations?**
Stories from Verisk and NBIM are part of the guide. Anthropic's claim is that financial services leaders like these two are using AI agents to shorten weeks-long loan processes to same-day approvals, to catch fraud before it happens, and to help millions of customers at once.